A data analyst's nightly report counts agent sessions, and the number never rises above 100 even though the support team starts far more. His script reads one response and stops.

List Sessions for Managed Agents on Amazon Bedrock (beta) returns at most 100 results per page. A successful 200 response is a JSON object with a `data` array of sessions and two pagination cursors, opaque strings that start with `page_`. With the sessions omitted, it looks like this:

```json
{
  "data": [],
  "next_page": "page_N",
  "prev_page": "page_N"
}
```

To continue, the script passes the `next_page` value as the `page` query parameter of `GET /anthropic/v1/sessions`. It stops when `next_page` is null or omitted, which means no more results exist. Passing `prev_page` as `page` moves backward, and `prev_page` is null or omitted on the first page.